The lead developer of a video game studio's player-support bot is writing a design review. The bot calls Claude through Amazon Bedrock, and the review template has a column for the release stage of each dependency. He wants to know what to enter for the Anthropic safeguards offering that the team plans to adopt.

The correct entry is beta. Enterprise Frontier Safeguards (EFS) on Amazon Bedrock is a beta offering, and the review should carry that label rather than treat it as a finished release.

The beta status has a practical side worth a line in the review. While it lasts, some controls and data retention on Bedrock can differ from what Anthropic's EFS guide describes. AWS can supply the details, and AWS is also where the studio gets access to EFS on Bedrock and sets it up.